The Dragonboat plugin for Claude has an "Insights and feedback" capability. Its marketplace listing says the plugin can turn calls, meeting notes and other insights into intake, meaning structured incoming items, "with semantic and ontology meaning." After that conversion, the listing describes three further steps: analyzing the intake, prioritizing it, and linking it to portfolio items.